**Q: Old Claude Code installs still launch on a gateway despite `allowedProviders`. Fix? HIPAA rollout.**

Versions older than v2.1.285 ignore `allowedProviders`, the managed setting that blocks cloud providers and gateways, so they can still start on either one. The fix depends on how old the install is.

For v2.1.163 through v2.1.284, add `requiredMinimumVersion` set to `"2.1.285"` to the same managed settings, and those versions refuse to start:

```json
{
  "allowedProviders": ["anthropic"],
  "requiredMinimumVersion": "2.1.285"
}
```

Versions before v2.1.163 ignore `requiredMinimumVersion` as well as `allowedProviders`, so neither key stops them and you have to update those computers. Run `claude --version` in a terminal to see which group a machine is in. An installation that the HIPAA configuration supports prints `2.1.285 (Claude Code)` or a higher number.